`items.inference_data_privacy.safeguards_storage`, in the Anthropic Terraform provider's `anthropic_beta_workspaces` data source, shows where the data that Anthropic's safeguards systems retain for a Workspace goes. It has three read-only nested attributes: `external`, `internal` and `none`. A recent change may not have taken effect yet. The attribute is included even if the organization doesn't have External Storage enabled, although Terraform reads its parent, `inference_data_privacy`, only when `betas` contains `efs-2026-10-01`.